`/claude-api cost-optimize` and `/claude-api latency-optimize` are follow-up workflows to an eval hill-climb on a Claude-powered app. The hill-climb report names one of them if the loop's goal was neither cost nor latency and either still matters to the user. Unlike `/claude-api hillclimb`, which begins from the eval's failures, each of these begins from where the money or the time goes. Both use the existing eval to check that quality holds.